**`/reload-skills` in Claude Code**

`/reload-skills` re-scans the skill and command directories while a Claude Code session is running. Skills that were added or changed on disk during the session then become available, with no restart needed. When it finishes, the command reports how many skills are available and how many were added or removed by the scan.